**How do I make self-hosted Claude Managed Agents keep its data in a real database instead of losing it at every restart?**

Switch the store from `memory`, the default that a restart erases, to PostgreSQL. Two settings do it. `store.backend` (`CMA_STORE__BACKEND`) selects the store:

```yaml
store:
  backend: postgres
```

`store.database_url` (`CMA_STORE__DATABASE_URL`) holds the PostgreSQL connection string. It has no default and is required with `postgres`.

Switching also brings the remaining database settings into play, because the pool, polling, migration, and encryption settings apply only with `postgres`. Expect two further requirements: `server.api_key`, unless `auth.refuse_server_api_key` is `true`, and `CMA_STORE__CREDENTIALS_ENCRYPTION_KEY`, which the Docker Compose and Kubernetes installs set.